**Wait, allow, or check: three responses to a blocked bucket setup**

Ten minutes of waiting is the remedy when a brand-new Google Cloud project turns down a grant or the bucket during customer-owned storage setup for Claude's Enterprise Frontier Safeguards (beta). Allowing the accounts is the remedy when the refused grant was meant for an Anthropic account or for Cloud Storage. Checking your other policies is the remedy when an organization policy blocks the key or the bucket. Each ends with rerunning `terraform apply`. That rerun, using the same folder and identical values, is also what to do for any failure that has no specific fix listed.